**Getting command-line flags through to a stdio MCP server**

When a flag such as `--verbose` never arrives at a stdio MCP server started by the MCP Inspector, check whether the Inspector consumed it. A stdio server is a process that the Inspector spawns from the positional part of the command, and a flag with no separator in front of it is parsed by the Inspector. Placing `--` ahead of the server's own arguments solves this:

```bash
mcp-inspector node build/index.js -- --verbose --config /etc/myserver.conf
```

Both flags after the double dash reach `build/index.js`.